**Q: Our network team is adding PrivateLink for Claude Platform on AWS next week. I've booked time to update the base URL in all our services. How much work should I expect?**

You can drop that task. SDK clients and cURL requests keep the same base URL when traffic goes through AWS PrivateLink.

The hostname you already use, `aws-external-anthropic.{region}.api.aws`, is the service's private DNS name. When private DNS is enabled on the interface VPC endpoint, that hostname resolves to the endpoint inside your VPC.

The one thing to confirm with the network team is that condition: private DNS must be turned on for the interface endpoint. The `com.amazonaws.{region}.aws-external-anthropic` string that they work with is the endpoint service name, not a replacement base URL.